**Our designer wants to send an artifact she built in Claude to a client as a plain link. Where do I allow that? We're on a Team plan.**

The setting is called External sharing, and it exists on Claude Team and Enterprise plans. As an Owner or Primary Owner, go to Organization settings > Artifacts and turn on External sharing. Users can then share artifacts with anyone who has the link.

Be careful about switching it off later. Doing so blocks new link sharing, and it also stops public links that already exist from working until External sharing is back on. The only links that survive are those for artifacts you allowed individually.